**One permission behind a session debugger**

When the itinerary agent of a sailing-charter company gives an odd answer, engineers want to open that conversation, follow it live and inspect its side threads. The developer expected a long permission list for this debugger.

On Claude Platform on AWS, the IAM action `GetSession` authorizes every read inside a session: metadata (`GET /v1/sessions/{id}`), events, the event stream, resources and threads, down to each thread's events and stream (`GET /v1/sessions/{id}/threads/{id}/stream`). Only the picker that enumerates sessions, `GET /v1/sessions`, needs another action, `ListSessions`.

Four managed policies already carry `GetSession`:

- `AnthropicReadOnlyAccess`, `AnthropicInferenceAccess` and `AnthropicLimitedAccess` include it through their `Get*` wildcards.
- `AnthropicSelfHostedEnvironmentAccess` grants it explicitly.

The event stream is the conversation history, so a role attached to any of these four can read what was said in sessions.